An agent that already uses prompt caching can still get cheaper by sending fewer input tokens. Anthropic saw this on Claude Sonnet 5 with a triage agent: a 20-issue job that cost $0.57 USD a run with caching alone fell 26% to $0.42 USD, and its long variant fell 21%, from $1.38 to $1.09 USD. The figures average three runs per setting, made on August 19, 2026, with no thinking setting in the request. What produced the savings was resizing images and using tool search, which together are called input trimming.